# Advisor threads in Claude Managed Agents

In Claude Managed Agents (beta), a session's primary thread can be given an advisor, a model that it consults mid-turn for strategic guidance such as planning an approach or reviewing work before finishing. Every consultation runs in a thread of its own. That thread resembles a subagent's thread, where a delegated task runs, but it follows different rules.

**Visibility and reach.** An advisor does not count as a subagent. When the agent calls its `list_agents` tool, the advisor is absent from the result. The `send_to_agent` tool, which delivers a follow-up message to a subagent, has no way to address it. Consultation is reserved for the primary thread, so a subagent cannot ask the advisor for guidance.

**Place in the thread list.** Your client can still see advisor threads, because the session's thread list includes them. Two fields describe such a thread. Its `parent_thread_id` is the primary thread, and its `agent` takes the advisor form, `{"type": "advisor", "model": ...}`, filled in with the model you configured. For an advisor configured as `claude-opus-5-6`, the value is:

```json
{"type": "advisor", "model": "claude-opus-5-6"}
```

The 25-child-thread limit does not apply to these threads.

**Accounting.** A consultation is charged at the rates of the advisor model. Its tokens are reported in two places: the usage of the advisor thread and the usage totals of the session. If the session has a budget, consultations count against it at the advisor model's list price. Prompt caching for the advisor happens automatically and has no setting to configure.